The per-server `env` setting inside a server's `.mcp.json` entry supplies environment variables to an MCP server in Claude Code, and it doesn't depend on the launch environment or on workspace trust. It matters because Claude Code passes stdio servers its own environment minus the variables it strips from subprocesses. A variable that is missing from that environment and not set in the config entry never reaches the server.